Jonas added a "camera off" button to a language-exchange site. The camera does shut off, but a dark rectangle stays where the user's face was. This is expected in the Zoom Video SDK for Web: `await stream.stopVideo()` stops capturing video and turns off the camera, while the element that was attached remains and shows black or a placeholder. The video-rendering guide in the Zoom plugin for Claude cleans up with a second step, detaching the current user's video by ID:

```javascript
await stream.stopVideo();

const currentUser = client.getCurrentUserInfo();
await stream.detachVideo(currentUser.userId);
```

Jonas gets his own user's ID from `client.getCurrentUserInfo().userId` and passes it to `stream.detachVideo()` right after stopping capture.